Dmitri inherits a build pipeline and must add automatic plugin version updates. He wants to know which settings he can leave alone and which ones need a decision.

In the `bump-plugin-shas` GitHub Action from anthropics/claude-plugins-community, which refreshes pinned commit SHAs for external marketplace entries, several inputs have defaults. `marketplace-path`, the file listing the plugins, defaults to `.claude-plugin/marketplace.json`. `allowed-hosts` defaults to `github.com gitlab.com bitbucket.org`, the same SSRF (server-side request forgery) allowlist that the companion `validate-plugins` action uses. `npm-registry` is empty by default and exists for an optional internal mirror, so Dmitri sets it only if his team has one.

One input calls for action: `claude-cli-version` defaults to `latest`, but the action's README says to pin it in your workflow. Dmitri sets an explicit version there instead of relying on the default.